**Q: When a number can't be read on a prospect's statement, does Claude estimate it?**

No. The prospect-intake skill in Anthropic's Claude for Financial Advisors plugin tells Claude never to fabricate a figure that isn't legible or present on a file. Claude marks the gap "— not shown on file provided". There is one exception. If a connected meeting-intelligence tool (Zocks, for example) already captured that fact in a prior conversation with the prospect, Claude uses the captured fact in place of flagging it missing. A fact used this way is always labelled as coming from that conversation.